**Q: For capacity planning, can I multiply turns by `max_uses` to get the most web fetches Claude could ever make?**

Only with two caveats. On Claude's web fetch tool, the `max_uses` parameter limits the number of fetches within a single turn, so it is the right starting figure for ordinary Messages API requests.

The first caveat involves Resumable Messages, a feature in beta: a turn that you resume with a resumption token can exceed `max_uses`. Any estimate that includes resumed turns cannot treat the value as an upper bound.

The second is Managed Agents. Web fetch is on by default in the agent toolset there, but it comes without `max_uses`, so that parameter gives you no figure to multiply.